**Where data can leave a covered cloud session**

Claude Code cloud sessions can be covered by a Business Associate Agreement (BAA) once an Enterprise organization applies the unified HIPAA configuration and an Owner turns them on. That coverage doesn't extend to data that exits the session by an outbound path. Two settings can create such a path: network access and GitHub. Before enabling either of them, check the organization's own network policy, since the BAA with Anthropic doesn't follow data sent out that way.